**Q: I'm documenting our access model and want to know what each role in our Claude organization actually allows. Which Claude API calls give me that?**

Three GET requests in the Claude API's beta Organization endpoints read RBAC (role-based access control) Roles:

```
GET /v1/organizations/rbac_roles
GET /v1/organizations/rbac_roles/{rbac_role_id}
GET /v1/organizations/rbac_roles/{rbac_role_id}/permissions
```

List RBAC Roles, the first, returns the roles in the organization. Get RBAC Role, the second, retrieves one role by ID. The third, List RBAC Role Permissions, is the one that answers your question: it lists the permissions that the given role grants. To document every role, list the roles and call the `/permissions` path once for each of them.